A field technician's tablet starts long equipment diagnostics through an MCP server over patchy rural coverage. When a request times out, the app's developer, Tomasz, is afraid to resend it, because the diagnostic might run twice.

Client-generated task IDs in the Model Context Protocol proposal SEP-1686 (created 2025-10-20) address this. Their primary benefit is idempotent task creation, meaning that repeating the request does not create a second task. After a timeout, or after reconnecting from a dropped connection, Tomasz's client resends the task-augmented request with the same ID it generated. The server validates task ID uniqueness and returns an error for a duplicate, which tells the client that the task was already created.

This describes the experimental tasks feature of the `2025-11-25` specification as SEP-1686 recorded it. Later protocol changes are not reflected there, and the draft specification moves tasks into the `io.modelcontextprotocol/tasks` extension.